**Q: I clicked Add on our KMS key in Claude Enterprise and I'm waiting. How long does this take, and will it cover our existing data?**

Allow up to 30 seconds. After you add a customer-managed encryption key (CMEK) on Claude Enterprise, claude.ai runs a check on the key. Success shows **Encryption key configured.**, and you click **Done**. Failure shows **The encryption key couldn't be added.**, in which case you find the cause and try again. As for coverage, the key protects data written from the time it's added onward. Adding it also turns off or changes some features for every user in the organization, so let your users know which features changed.